Mei-Ling administers Claude for a research software group and must pick one review timing for all the repositories in the group's GitHub organization. In Claude's Code Review, the organization's row in the **Repositories** table (**Organization settings > Claude Ship** on claude.ai) has a **Review runs** setting with four choices. **Once after PR creation** reviews a pull request when it is opened, reopened, or marked ready for review. **After every push** reviews on pushes to the pull request branch. **Manual (@claude review)** runs a review when someone requests it by comment. **Off** is the fourth. She clicks **Edit**, selects one, and confirms. Automatic reviews skip drafts and pull requests from forks. Covering the organization needs a connected GitHub account that owns it, github.com hosting, and a monthly spend limit.